In the Claude for Manufacturing plugin, a naive data source is one whose timestamps are bare local times with no offset or zone suffix. When such a data source also has no declared timezone, it is "effectively blocking downstream" but does not block onboarding. Setup completes. Afterwards, under the plugin's shared rule in `absent-is-not-zero.md`, any skill asked to correlate that data source is told to refuse and report the alignment gap instead of producing a correlation nobody can trust.